**New to this. What exactly does claude.ai Security posture grade? And if I build a report across several organizations, can I match items up between them?**

Security posture works through a list of controls and assigns a result to each. A control is a single recommended setting or practice; single sign-on is one example. Every control has a display name and an identifier such as `sso_enabled`.

Matching across organizations is straightforward because a control's identifier is identical for every organization. When you pull results through the Compliance API, join on the identifier. The current-results endpoint reads one organization per call and gives each listed control's `id`, `display_name`, and result in `rating`, so `id` is the field to line up.